**Iterating `threads.events.list` for a thread's history**

`threads.events.list`, reached through `client.beta.sessions` in the Python SDK, yields every past event of one session thread in Claude Managed Agents (beta), which gives a complete history of that thread. Pass the thread ID first and the session ID as `session_id`, then loop over the result. This sample prints the `type` and `processed_at` of each event. For a workflow run's thread, the list can be empty just after `session.thread_created`.

```python
for event in client.beta.sessions.threads.events.list(
    thread.id,
    session_id=session.id,
):
    print(f"[{event.type}] {event.processed_at}")
```